**Migrating an early prototype**

Amara built a Model Context Protocol (MCP) server from an early design sketch for subscribing to upstream occurrences. It advertises a top-level `events` capability, and she wants to know whether it matches the accepted design.

It does not match yet. The MCP Events Extension (SEP-3415, created 2026-10-05, status Final) does not include that top-level key, even though prototypes advertised it and at least one deployed client reads it. Implementations written against the sketch migrate to the `extensions` entry used in capability negotiation.

The methods and payloads are otherwise as the sketch defined them, with two exceptions that Amara must handle. The error code numbers differ, and results need the `resultType` field that the `2026-07-28` protocol revision requires. Her migration has three parts: the capability entry, the error codes and `resultType`.